**Q: I've scheduled shops for years. Why would Claude for Manufacturing's `daily-production-report` skill spend space listing things it never looked at?**

The list tells you how much of your own judgment is still required. The skill's `reschedule-scope.md` file tells Claude to state what was not checked. A move traced through due dates but not through tooling availability, operator certification or material on hand is a partial check, and saying so keeps it useful.

The file's example lists as unchecked "whether cell B has the fixture, whether second shift has a certified operator for 4402, and material availability."

With checked and unchecked items spelled out, a scheduler can accept or reject the move without rebuilding the analysis. A scheduler given a bare proposal, the file says, will either over-trust it or ignore it.